**Q: Quick reference needed: list prices and default effort for Claude Fable 5.2?**

On the Messages API, Claude Fable 5.2 runs at `high` effort unless you choose another level. Its list prices in USD per million tokens are:

| Token type | Price |
| --- | --- |
| Input | $8 |
| Output | $40 |
| Prompt cache read | $0.20 |
| Prompt cache write, 5-minute duration | $10 |
| Prompt cache write, 1-hour duration | $16 |

A 1-hour write therefore costs $6 USD more per million tokens than a 5-minute write on this model. The $0.20 USD read price belongs to Claude Fable 5.2 specifically, since cache read prices vary from model to model.